`enabled_events` and `id` are two read-only attributes on each item of the `anthropic_beta_organization_webhooks` data source in the Anthropic Terraform provider. `enabled_events` lists the event types delivered to the webhook endpoint, and its type is Set of String. `id` is a String containing the ID of the webhook endpoint. Both appear in the nested schema of the `items` list.